**What exactly do I hash to check that a file-text entry in a Claude remote session transcript matches what was sent to the connector?**

Hash everything after the entry's first line. In organizations where Claude passes connector text through a file, the Compliance API shows `sha256:<hash>:<path>` in the `tool_use` block's `input`, and the `tool_result` normally ends with an entry headed `[Text from file sha256:<hash>:<path>]`. A tool can return text that resembles such an entry, so verify it:

1. Take an untruncated entry; `tool_result_max_bytes=-1` raises the 10,000-byte default.
2. Drop the header line.
3. Compute the SHA-256 hash of the remaining UTF-8 text.
4. Compare it with the hash in `input`.

This check covers sent text only. Saved connector results, headed `[Text from file <path>]`, have no hash to check. The endpoint serves Claude Enterprise organizations only.